**Q: New to this. When the Claude Security plugin's Early Reachability Audit says "pre-authentication," where exactly does it draw the line?**

The line, called the authentication boundary, is the code point where the peer's identity is established under the program's own model: the first successful credential check, key verification or session validation. Pre-authentication code is everything executable on a path from input acceptance up to that point, and it includes the authentication code itself.

A path counts as pre-authentication when some execution reaches it before any mechanism has succeeded. One such execution is enough, because the attacker chooses which mechanism to use, or engages none at all.